Two engineering firms are merging under a new name, and Rafael must move everyone's email to the new domain without people losing their Claude chats. Staff sign in to Claude with their Google work accounts.

With Google Workspace single sign-on for Claude, the address Google sends picks the account, and an existing account's address can't be changed. Rafael's path depends on whether the organization uses Google directory sync (SCIM), which exists on Enterprise plans and eligible Console organizations.

Without directory sync, he verifies the new domain in Claude, keeps the old domain verified, and has Google keep sending each user's current address through a custom user attribute in the Claude SAML app.

With directory sync, that method doesn't work, because SCIM always sends the primary email. He would then keep the old domain as the primary email for Claude users and add the new domain as an alias.